**Comparing Signeasy's tool families for requests, contracts, documents and accounts**

The Signeasy plugin for Claude lists 24 tools, every one beginning with `signeasy_`, which span signature requests, contracts, documents, templates, workspaces and account information. Eighteen of them fall into the families compared below, grouped by the subject in each tool's name; the other six concern signing status.

| Family | Count | Tools |
|---|---|---|
| Signature requests | 3 | `signeasy_create_signature_request`, `signeasy_create_signature_request_preview`, `signeasy_cancel_request` |
| Contracts | 5 | `signeasy_query_contracts`, `signeasy_count_contracts`, `signeasy_aggregate_contracts`, `signeasy_get_contract_details`, `signeasy_get_contract_field_values` |
| Repository filters | 1 | `signeasy_get_repository_filters` |
| Documents | 4 | `signeasy_list_documents`, `signeasy_list_document_sources`, `signeasy_get_document_signers`, `signeasy_get_document_download_url` |
| Templates | 2 | `signeasy_list_templates`, `signeasy_get_template_details` |
| Account and workspaces | 3 | `signeasy_get_account_info`, `signeasy_get_account_summary`, `signeasy_list_workspaces` |

The families differ in their verbs. Only the signature-request tools use "create" or "cancel": two names start with "create", one of them ending in "preview", and one starts with "cancel". The contract family has the widest range, since it alone uses "query", "count" and "aggregate", and it also has two "get" tools, one named for contract details and one for contract field values.

Documents and templates both pair "list" with "get". For documents there are two of each, and for templates there is one of each. In the account and workspace family, the two account tools use "get" while the workspace tool uses "list".